**Porting guide: turning a Google Cloud CMEK script into an Azure one**

Your team has a Python script that adds a Google Cloud KMS key to Claude Platform as a customer-managed encryption key (CMEK), and you now need a version for Azure Key Vault. Both versions call the same Admin API method, and the edit is confined to `provider_config`, the dictionary that identifies the key.

The Google Cloud original passes:

```python
provider_config={
    "type": "gcp",
    "key_name": "projects/<your-project-id>/locations/<region>/keyRings/<your-keyring-name>/cryptoKeys/<your-key-name>",
}
```

The Azure version in full:

```python
client = anthropic.Anthropic()

external_key = client.organization.external_keys.create(
    display_name="<friendly-name>",
    geo="us",
    provider_config={
        "type": "azure",
        "vault_uri": "https://<your-vault-name>.vault.azure.net/",
        "key_name": "<your-key-name>",
        "tenant_id": "<your-tenant-id>",
    },
)
```

**What carries over.** The `display_name` argument and `geo="us"` appear in the documented calls for AWS, Google Cloud and Azure alike, so both arguments stay in the script. Pick whatever display name suits the new key.

**What is added.** Besides `type`, Google Cloud takes a single field, while Azure takes three. The new ones are `vault_uri`, written as `https://<your-vault-name>.vault.azure.net/`, and `tenant_id`, which is the tenant ID of the vault.

**What keeps its name but changes its content.** `key_name` exists in both dictionaries, which makes it easy to overlook. The long path starting with `projects/` belongs to Google Cloud. Azure expects only the name of the key in that field.

A later port to AWS KMS would drop `key_name` altogether. Its dictionary holds `"type": "aws"` and one other field, `kms_arn`, which contains the key ARN.